**Why does Claude's `thinking` take an object instead of true or false?**

*First week with the Messages API. I expected a simple boolean.*

There are four modes, so the `thinking` field on `messages/create` (listed as `create.thinking` in the API reference) carries a `type` that picks one:

- `"adaptive"` leaves the decision to Claude, which determines whether to think and how much.
- `"enabled"` is extended thinking, where Claude works against a token budget. It is deprecated.
- `"disabled"` produces no thinking.
- `"between_tools"` drops the up-front thinking, and progress updates come back with text.

```json
{"thinking": {"type": "adaptive"}}
```

Support differs by model, and an unsupported type returns a 400 error. `"between_tools"`, for instance, is accepted only by Claude Sonnet 5.5.